**Q: I've built a few vector search apps and I'm reading the Claude Cookbook's MongoDB RAG example. Which field of each article gets vectorized, and where is the vector stored?**

The March 2024 notebook embeds the `description` field of each tech news article. One line of Python applies the embedding helper to that column of the pandas DataFrame `combined_df` and writes the results to a new column named `embedding`:

```python
combined_df["embedding"] = combined_df["description"].apply(get_embedding)
```

`get_embedding` is the notebook's function that sends a string to VoyageAI's `voyage-large-2` model and returns the vector as a list of floats. The column name matters later, because the MongoDB Atlas vector search index uses `embedding` as its path.